**Q: How can my Rust program look up which models exist, or check one by its ID, using Anthropic's SDK?**

Use the `client.models()` accessor in the Anthropic Rust SDK, which has one method for each job. For the list, `client.models().list(ModelListParams)` sends `GET /v1/models`, and awaiting it produces a `Page<ModelInfo>`. For a single model, `client.models().retrieve(ModelRetrieveParams)` sends `GET /v1/models/{model_id}` and produces one `ModelInfo`. Both methods describe a model with the same `ModelInfo` type; the only difference in the return value is that `list` wraps those entries in a `Page`.